Deciding which team members may run smart reports in a Claude Enterprise organization takes one of three roles. The person can be an Owner, a Primary Owner, or in a custom role with two permissions together, Analytics and Identity & Access. A custom role carrying just one of the two doesn't qualify. For people who lack a qualifying role, the "Manage access" button isn't shown at all.